Claude Whiteboards is a digital whiteboard and one of the new artifact types Anthropic introduced for Claude, together with Claude Sheets and Claude Data. A team can use it in a meeting to lay out and organize ideas together. Afterward, the team can ask Claude to summarize the findings.